An internal auditor is mapping an automated ledger-matching process. She wants to know exactly which component opens the files that custodians and counterparties send, and what that component is able to do.

In the GL Reconciler managed-agent template, part of Anthropic's anthropics/financial-services repository, the security table lists three tiers: the `reader`, the orchestrator and the `resolver`. Only the `reader` is marked as touching untrusted documents. Its tools are `Read` and `Grep` only, and it has no connectors, so it holds no write tool and no link to the general ledger or subledger. The limits exist because outsiders author those statements and may embed adversarial instructions in them. The auditor can record the `reader` as the one tier of the three that is exposed to outside text, and the one with the shortest tool list.